**Attach a policy, or run commands: granting secret access by provider**

Granting a self-hosted Claude Managed Agents server permission on its secret manager follows one of two patterns for AWS, HashiCorp and Google Cloud. On Google Cloud Secret Manager, you execute a set of commands, which are written as comments inside `iam/gcp-secret-manager-role.yaml`. On AWS Secrets Manager or HashiCorp Vault, you edit a policy so that its placeholders hold your values and attach the result to the identity under which the server runs. Those policies are `iam/aws-secrets-manager-policy.json` and `iam/hashicorp-vault-policy.hcl`.